After a merger, a gardening-advice app's developers hold credentials for two Anthropic organizations, and one `.env` file carries no label. Someone suggests listing the members and recognizing names to work out which organization it belongs to.

The Admin API has a direct call that returns information about the organization itself: `GET /v1/organizations/me`. In the Python SDK (releases from August 26, 2026 on), it sits right on the organization accessor:

```python
client.beta.organization.retrieve()
```

The `ant` CLI form is:

```bash
ant beta:organization retrieve
```

A space comes before `retrieve`. Sub-resources such as members use a colon, as in `ant beta:organization:users list`, but this command has no sub-resource. The client and CLI read `ANTHROPIC_API_KEY` (an Admin API key, or an organization-scoped key linked to a user or service account) or `ANTHROPIC_AUTH_TOKEN` (an `org:admin` OAuth token). With both set, they use the API key.